**A 400 on a Workspace update that mentions neither storage nor keys**

Not every status 400 from a Workspace update on the Claude API names storage, an external key or a user profile. The value of `error.details.error_code` may instead be one of four codes ending in `_required`: `grant_required`, `baa_confirmation_required`, `approval_required` or `access_transparency_required`. It may also be `workspace_policy_violation`, `organization_not_eligible` or `human_review_not_available`. These seven are HTTP 400 codes of the beta Update Workspace endpoint.